Members of an Enterprise plan organization keep the ability to pick a model by hand after model routing is enabled in unified Claude: any model they have access to remains selectable. What changes is their default. For the members covered by the rollout, a new entry shows up in the model picker and takes over as the default selection. That entry is Auto, the beta model router that picks a model and effort level for each chat.